**Q: How does the QuickDesign skill keep the speaker's voice the same across a multi-segment Seedance video?**

The first segment supplies the voice for the rest. In the QuickDesign CLI skill's Seedance 2.0 R2V workflow, segment 1 is generated first, on its own, with native audio. Its audio is extracted to an MP3 with ffmpeg, and segments 2 to N are then generated in parallel, each with `--reference-audio seg1-audio.mp3`. Because any defect in segment 1 carries into the others, the skill has Claude wait for the user's approval of segment 1 before rendering the remainder.

```bash
ffmpeg -y -i seg1.mp4 -vn -acodec libmp3lame -q:a 2 seg1-audio.mp3

quickdesign video generate --provider seedance \
  --reference-image seg2.png --reference-audio seg1-audio.mp3 \
  --duration 12 --aspect-ratio 9:16 --resolution 1080p \
  -p '...' -o seg2.mp4 --wait &
```